**Tracing a tool call back to the script that made it**

In programmatic tool calling on the Claude API, Claude's script appears in a code execution `server_tool_use` block, and the calls it makes to your tools appear as `tool_use` blocks. Linking a call to its code execution run takes one comparison: the server block's `id` equals the `tool_id` inside the call's `caller` field. This Python function finds the run among content blocks held as dicts:

```python
def find_run(content, tool_use):
    run_id = tool_use["caller"]["tool_id"]
    return next(
        b for b in content
        if b["type"] == "server_tool_use" and b["id"] == run_id
    )
```